A partner asks a ticket-resale marketplace to let its agent call a hostname that the partner controls. The marketplace's engineer is inclined to agree, reasoning that internal addresses are blocked anyway. The agent runs on Claude Managed Agents (beta) in sandboxes from the `cma-sandboxes` Helm chart, on Google Kubernetes Engine (GKE) with Dataplane V2, and `egress.mode` is set to `fqdnGke`, the mode that limits connections to port 443 on listed hosts.

That reasoning holds only for the default egress mode, which blocks private address ranges, the cloud metadata server, and the addresses in `egress.clusterCIDRs`. The `fqdnGke` mode carries no list of blocked ranges. It permits whatever address a listed name resolves to, so the party that controls a host's DNS decides where the sandbox may connect. The partner's hostname belongs in `egress.fqdnGke.hosts` only if the marketplace trusts that host's DNS.